The rule engine in Anthropic's cookbook "Content policy enforcement with Claude" is about 200 lines of plain Python with no model calls, kept in `engine.py`. It applies the rules compiled from a content policy to the typed fields extracted from a submission and produces the verdict. Alongside the verdict it gives a trace showing which rules fired and why. The cookbook sums up its behavior as "Same inputs, same verdict, every time."